**A token tied to a workspace that Terraform can't pin**

One credential for the Anthropic Terraform provider is tied to a workspace yet forbids `workspace_id` in its provider block. The tie matters for organization webhooks, which the credential can manage only when its workspace is the organization's default workspace. This is a federation token with `org:admin` as its only OAuth scope. It shares the ban on `workspace_id` with the other organization-level credentials: Admin API keys, and logins limited to `org:admin`, which unlike the federation token aren't tied to any workspace.